**Claude Code just told me `In order to access this model, your organization or workspace must have data retention enabled.` How do I get working again?**

Switch to a model that is available under Zero Data Retention (ZDR). In Claude Code, run this command to move to Claude Opus 5.5:

```
/model claude-opus-5-5
```

Some models, such as Claude Opus 5.6 and the Claude Fable 5.2, Fable 5.1 and Fable 5 models, are Covered Models that require data retention by default, while Opus 5.5 remains usable for ZDR organizations on Claude for Enterprise. Should the same message come back after you switch, change the model in the place where you originally set it.